Signing a DMCA counter-notice carries two commitments at once: the statement is made under penalty of perjury, and the signer consents to federal court jurisdiction. In the wording of Anthropic's ip-legal takedown skill (claude-for-legal repository), the second is "a jurisdiction admission you make by signing", which means agreeing to be sued in federal court in the claimant's judicial district or, for someone outside the US, designating a district. The skill delivers both warnings in a pre-delivery gate titled "BEFORE THIS COUNTER-NOTICE GOES ANYWHERE".